**Can I edit or delete a session through the Claude Compliance API's session endpoints, and is there one URL for everything?**

Neither. The session endpoints, available only to Claude Enterprise organizations, are read-only, and they come in two families:

```
/v1/compliance/apps/sessions/local
/v1/compliance/apps/sessions/remote
```

The local family returns sessions that run on users' machines. The remote family returns sessions that run in the cloud in Anthropic-managed environments, plus Claude Tag sessions on a self-hosted runner pool and sessions in the new projects experience wherever they run.

Responses identify the product with a `product_surface` value, for example `claude_code` on the local side or `cowork_remote` on the remote side. An export covering both kinds of session has to query both paths.